**Q: Steps to compile one of the Zoom Video SDK Windows sample apps?**

The Zoom plugin's Video SDK Windows samples reference gives five steps, in order. Open the sample's solution file, the one ending in `.sln`. Set the platform to x64. Set the configuration to Release. Build the solution, which has the shortcut Ctrl+Shift+B. Finally, copy the SDK DLLs into the output directory; the reference lists this as its own step after the build. These steps assume the prerequisites the same reference names: Visual Studio 2019 or 2022, Windows SDK 10.0.19041.0 or later, and the Zoom Video SDK downloaded from the Marketplace.